Stripe serves the content-strategy skill in Anthropic's Small Business plugin as a data source for subscription and recurring revenue, where the business has any. The skill notes that this data is useful for spotting one pattern in particular: a product whose one-time sales are flat but whose recurring base is growing. Finding such a product changes what the sales brief says to promote and how to promote it.